A fleet administrator wants to match Claude Code sessions against an inventory of Linux, macOS, and Windows laptops, where several machines share similar names. He needs to know what identifier the telemetry can carry.

The `host.id` attribute fits. Claude Code v2.1.326 or later adds it to the resource block of its OpenTelemetry data when `OTEL_RESOURCE_INCLUDE_HOST=1` is set. The value is the operating system's machine ID, sent without hashing:

- On Linux, it is the contents of `/etc/machine-id`.
- On macOS, it is `IOPlatformUUID`.
- On Windows, it is the `MachineGuid` registry value.

He can record those same values in his inventory and join on them. His query should tolerate gaps, because Claude Code omits `host.id` when it can't read one, for example inside a container whose image has no machine ID.